# Code review: routing Claude Code through an LLM gateway to Claude Models on Google Cloud (Anthropic managed)

The proposed settings point Claude Code at an LLM gateway that sits in front of the Claude API that Anthropic runs through a Google Cloud project. In this setup the gateway attaches the Google credentials itself.

```json
{
  "env": {
    "ANTHROPIC_GOOGLE_CLOUD_BASE_URL": "https://gateway.example.com/v1/messages",
    "ANTHROPIC_GOOGLE_CLOUD_LOCATION": "global"
  }
}
```

**Missing provider switch.** `CLAUDE_CODE_USE_ANTHROPIC_GOOGLE_CLOUD` is required. Setting it to `1` is what sends model requests to this provider.

**API path in the base URL.** `ANTHROPIC_GOOGLE_CLOUD_BASE_URL` replaces the base URL that Claude Code would otherwise build from the project, location and workspace ID. Claude Code appends the API path, such as `/v1/messages`, on its own, so remove it from the value.

**Token handling.** Because this gateway adds the credentials, set `CLAUDE_CODE_SKIP_ANTHROPIC_GOOGLE_CLOUD_AUTH` to `1`. Claude Code then sends no Google access token.

**Redundant location.** `ANTHROPIC_GOOGLE_CLOUD_LOCATION` is optional and sets the location in the request URL. Its default is already `global`.

**Workspace ID.** Omitting `ANTHROPIC_GOOGLE_CLOUD_WORKSPACE_ID` is acceptable here, since it is required only when no base URL is set.

**Project ID.** `ANTHROPIC_GOOGLE_CLOUD_PROJECT` is recommended. In its absence Claude Code uses `GOOGLE_CLOUD_PROJECT`.

Revised version:

```json
{
  "env": {
    "CLAUDE_CODE_USE_ANTHROPIC_GOOGLE_CLOUD": "1",
    "ANTHROPIC_GOOGLE_CLOUD_PROJECT": "my-project-id",
    "ANTHROPIC_GOOGLE_CLOUD_BASE_URL": "https://gateway.example.com",
    "CLAUDE_CODE_SKIP_ANTHROPIC_GOOGLE_CLOUD_AUTH": "1"
  }
}
```